**Overwriting an async tool's result when newer output arrives (Go SDK)**

*My Go agent on the Claude API has a long-running async tool call. Compaction at a token threshold ran while it was still going. Can I replace its stored result in place as fresh output comes in?*

Leave it alone. For an async tool call that was running during compaction at a token threshold, the call and its latest result should stay as they are in `Messages`, the name that the Go and C# SDKs use for `messages`. Send each later result in a new block. Editing or removing such a call is one cause of the error that includes this text:

```text
The block is bound to a different conversation
```

It isn't the only cause, so look further if that call is untouched.